A week after finishing setup, a product attorney at a hardware maker finally gets Slack connected. He wants his legal review plugin to notice without repeating every question, and he wants to see where his earlier answers were saved.

For Anthropic's product-legal plugin (repository anthropics/claude-for-legal), he re-runs the cold-start interview with one flag:

```
/product-legal:cold-start-interview --check-integrations
```

This re-probes the connectors and updates `## Available integrations` without re-interviewing him. His answers to Part 0, the opening questions on role and connections, live in `~/.claude/plugins/config/claude-for-legal/product-legal/CLAUDE.md`. The interview writes them as `## Who's using this` and `## Available integrations` sections placed immediately after `## Who we are`, and it updates `## Outputs` so the work-product header is conditional on the user's role.